**How to use Claude Cowork to fill an open role and plan the onboarding**

These steps follow the Claude Academy nonprofit hiring tutorial, in which an operations manager has a vacancy for a development associate and uses Claude Cowork to hire and onboard that person.

1. **Start from the open role.** In the tutorial, the starting point is an empty seat. The operations manager needs a development associate, and nothing has been hired yet.

2. **Ask Claude for the hiring packet.** In Claude Cowork, Claude can build the packet for the role. A hiring packet here means three pieces: the job post, an interview guide and a screening rubric. A request might read: "We have an opening for a development associate. Build the hiring packet: job post, interview guide and screening rubric."

3. **Make the hire.** In the tutorial, the operations manager makes the hire, and Claude's next piece of work starts after that point.

4. **Ask Claude to plan the first 90 days.** Once the hire is made, Claude in Claude Cowork can lay out the new team member's first 90 days. The plan does not begin on the start date. It begins earlier, with the paperwork and setup required before day one. A request might read: "We've hired our development associate. Plan her first 90 days, starting with what needs to happen before she starts."

The order matters in the tutorial: the packet comes before the hire, and the 90-day plan comes after it.